**When a Claude eval has too many inputs to read**

Approval of an eval's inputs only means something if a person has looked at them. With far more than a hundred cases for a Claude-powered application, a full read tends not to happen. The work is then split in two: programmatic checks run over the cases nobody reads, while a human goes through a selection spread across the kinds of case in the set. That selection is called a stratified sample.